**My check `response.stopReason().equals(StopReason.REFUSAL)` never fires in the Claude Java SDK. Is that the wrong constant?**

`StopReason.REFUSAL` is the correct constant, but the two sides of your comparison have different types. `stopReason()` returns an `Optional`, so it has to be compared with `Optional.of(StopReason.REFUSAL)`:

```java
if (response.stopReason().equals(Optional.of(StopReason.REFUSAL))) {
    response.stopDetails().ifPresent(details ->
        details.category().ifPresent(category -> System.out.println("Category: " + category)));
}
```

A stop reason is the field that says why the response ended, and `REFUSAL` marks a refused request. When the comparison holds, the response also carries structured information about the refusal in `stopDetails()`. For calls through `client.messages()`, `StopReason` is imported from `com.anthropic.models.messages`.